`token_lifetime_seconds` is the federation rule setting that determines how long an Anthropic access token minted through Workload Identity Federation lasts. It accepts values from 60 to 86,400 seconds, and the default is 3,600. A federation rule is the resource that maps a JWT from your identity provider to a service account for Claude API access.